**My Claude app answers questions from a search index that changes constantly. Can I sort out test data for the eval later, once the grader is written?**

Settle it at the start. A flow that depends on live external state, such as a database, a search index or a customer's private documents, needs fixtures (fixed test data) or a test instance before its eval can be reproducible. With an index that shifts between runs, you're no longer comparing like with like when you change a prompt or model. Whether fixtures or a test instance exist shapes everything downstream in the eval's design, so find out while you're still reading the flow's entry point, before you collect inputs or write the grader.